Before forwarding an answer to his director, a program lead wants to check where each statement came from. A smooth paragraph is no use to him if he cannot trace its sentences back to a message or a file.

Under the knowledge-synthesis skill in Anthropic's enterprise-search plugin, every claim in a synthesized answer must be attributable to a source. The skill uses two forms. Direct references get inline attribution, as in its example, where ~~cloud storage is a placeholder for a connected tool:

```
Sarah confirmed the REST approach in her email on Wednesday.
The design doc was updated to reflect this (~~cloud storage: "API Design Doc v3").
```

For completeness, a "Sources:" list closes the answer, with entries such as:

```
- ~~chat: #engineering discussion (Jan 14) — initial decision thread
```

The lead can check a claim where it appears or work through the list at the end.